**Checking pod readiness and tunnel authentication on Helm**

To learn whether a Helm-deployed Claude Enterprise MCP tunnel is connected after a forward proxy setup, gather two things: the readiness of the gateway pods, and the tunnel client's log lines reading `relay authenticated` (Anthropic accepted the connect token) or `at capacity`. Both come from `kubectl`, shown here for an install named `mcp-tunnel`:

```bash
kubectl -n mcp-tunnel get pods -l app.kubernetes.io/component=gateway
kubectl -n mcp-tunnel logs -l app.kubernetes.io/component=gateway -c tunnel-client --prefix --tail=-1 |
  grep -E "relay authenticated|at capacity"
```